Anthropic's guide "The AI Investment Firm" includes a part on front-office trading and execution, and it names four main use cases for Claude there. The first is running trader analyses in a sandbox, and the second is investigating execution problems. Answering cross-asset questions through market-data connectors comes third. The fourth is parsing dealer runs, broker email and chat into structured quotes.